**Sending Claude one file's diff from Claude Code's classic renderer**

If you want to question Claude about the changes in a particular file, you can have Claude Code include that file's diff with the prompt you write next. Run `/diff` to bring up the diff dialog and make sure it shows `Current`, the working-tree view. Open the file's diff and keep pressing Tab until the highlight reaches the button for attaching it, then confirm with Enter. That button is labeled `ask`.